Attio is a CRM (customer relationship management system) with an integration listed in the Claude marketplace at claude.com/marketplace/plugins/attio. The listing's tagline describes the integration in one line: "Search, manage, and update your Attio CRM from Claude." A user adds it by selecting the "Add to Claude" button on that listing page, which opens in a new tab.